`Ctrl+X Ctrl+E` became an alias for opening the external editor in Claude Code 2.1.83; it is the readline-native binding, and `Ctrl+G` still works. `Ctrl+X Ctrl+K` took over "stop all background agents" from `Ctrl+F`, so that the shortcut stopped shadowing readline forward-char. The actions `chat:killAgents` and `chat:fastMode` became rebindable via `~/.claude/keybindings.json`. `Ctrl+L` was changed to clear the screen and force a full redraw, while `Ctrl+U` or double-Esc clears the prompt input.